# Five misconceptions about serving plugin versions through the Plugins API

Each item concerns organization-owned plugins in Claude Enterprise. The served version is the one members receive, and a pinned plugin stays on a chosen version.

**"Every version carries a scan result."** Content scanning is an organization setting in claude.ai and is not offered with customer-managed encryption keys or zero data retention. When it is on, newly stored versions are scanned, with some claude.ai exemptions. An unscanned version shows `content_scan: null`.

**"My upload is held until its scan passes."** API uploads never wait. Once one is served, members are without the plugin until the background scan reads `completed` with `pass` or `warn`, and no earlier version fills in. Pinning first keeps members on the current version, but it is irreversible.

**"`scan_failed` always means a `fail` verdict."** With scanning on, a request to serve a version returns `400 scan_failed` for `fail`, for `unknown`, and for `errored` with any `reason` except `scan_unavailable`; all of these are withheld from members. With `scan_unavailable`, the response does not show withholding, and the request rechecks the scan, returning `503` if the result remains unavailable or `400 scan_failed` if the scan could not run.

**"Rollback needs its own endpoint."** Send `POST /v1/organizations/plugins/{plugin_id}` with `served_version_id` set to an earlier version, or to a later one to roll forward. Either choice pins the plugin permanently.

**"Setting the already served version does nothing."** A successful request sets the pin through the API again and cancels any wait for a scan. Since no field shows where the pin was last set, a pipeline that should decide what is served sends this request on every run.